**Decision guide: where a bug in anthropic-sdk-rust gets fixed**

Anthropic's Rust SDK for the Claude API is mostly generated from the OpenAPI spec, and hand-written code sits on top. CLAUDE.md in anthropics/anthropic-sdk-rust says that generator-owned behavior is fixed in the generator or the spec. It also notes that its rules on generated code don't depend on the language, and that the SDKs for this API in other languages carry the same text.

**Does a real response fail to fit the generated types?** A missing field, an unknown enum member or a nullability mismatch is a spec bug.

**Is the generated plumbing broken?** Faults in request building, retries, SSE decoding or serialization are generator bugs.

**Is the owner of the line unclear?** Location won't answer that. No marker comment identifies a generated file, and hand-written methods, imports and blocks sit inside many of them. Git history does answer it: commits from the generator have a `Stainless-Generated-From: <sha>` trailer that hand-written commits lack, and the SHA holds the generator's output with no hand-written code in it.

```
git log -1 --grep='^Stainless-Generated-From: ' --format='%(trailers:key=Stainless-Generated-From,valueonly)'
git fetch origin <sha>
git diff <sha> -- <path>
```

The first command prints the latest SHA, the second fetches it, and the third compares a file with it. A line present only on your side was written by hand. A line present in the generated commit probably needs its fix in the generator.

**Must a local patch land before the upstream fix?** In that case the PR states that the real fix is upstream.